**Q: I set `"disableBrowserExternalNavigation": "true"` in our managed settings, and external sites still open in Claude Desktop. What did I miss?**

The quotes are the problem. The value must be the JSON boolean `true`, and the string `"true"` is ignored.

```json
{
  "disableBrowserExternalNavigation": true
}
```

Once it's set correctly, external sites are blocked for both users and Claude in the Browser pane, while localhost previews in the Code tab still load. In Cowork and chat, the setting turns off the built-in browser. It has one more effect: HTML files that users open in Desktop's SSH and WSL sessions don't run scripts. For the file pane, that script blocking requires Claude Desktop v7.37095.0 or later.